The Connector options step in the Claude for Manufacturing plugin's `onboarding` skill lists four things it never does. It never describes setup steps for a system outside the four-row setup table, since that is the job of the `custom-connector` skill once the plant chooses. It never attempts a connection or takes a credential. It never recommends a third-party server. And it never reports a system as connectable because a search result looked plausible.